**Q: I'm an Owner on our Team plan. How do I switch off Claude Code scheduled tasks for everybody, and will the ones people already built carry on?**

Use the **Scheduled tasks** toggle at **Organization settings > Capabilities > Remote sessions** (claude.ai/admin-settings/capabilities). Owners on Team and Enterprise plans can turn it off for all members.

Existing tasks don't carry on. When the toggle is off, existing scheduled tasks stop running and members can't create new ones, so a colleague's nightly issue cleanup or PR review task would stop. The same toggle must be on for either kind of cloud scheduled task: the research preview kind in Claude Code (formerly routines) and the kind in claude.ai chat and Claude Cowork.